**How to deploy the commerce-agents merchant agent to Managed Agents**

These steps put the merchant agent from the anthropics/commerce-agents repository on the Managed Agents API (beta).

1. Preview the request. The deploy script resolves the manifest with `commerce_common.manifest`. It is a dry run by default and prints the `/v1/agents` body.

```bash
scripts/deploy_managed_agent.sh merchant-agent/managed-agents/merchant-agent
```

2. Start the reference MCP server, which wraps a `MerchantBackend`. It serves `127.0.0.1:8201/mcp`, so expose it through an HTTPS tunnel or your gateway.

```bash
python merchant-agent/managed-agents/merchant-mcp-server/merchant_mcp_server.py
```

3. Deploy for real. With `--live`, the script uploads the five skills, creates the agent and prints its id.

```bash
export ANTHROPIC_API_KEY=<API_KEY>
export MERCHANT_MCP_URL=https://<YOUR_HOST>/mcp
scripts/deploy_managed_agent.sh merchant-agent/managed-agents/merchant-agent --live
```

4. Create an environment. The config is of type `cloud` with `limited` networking, MCP servers allowed, and your MCP host on the allowed list. Requests carry the version header `2023-06-01` and the beta header `managed-agents-2026-04-01`.

```bash
H=(-H "content-type: application/json" -H "x-api-key: $ANTHROPIC_API_KEY"
   -H "anthropic-version: 2023-06-01" -H "anthropic-beta: managed-agents-2026-04-01")
curl -sS https://api.anthropic.com/v1/environments "${H[@]}" -d '{"name": "back-office",
  "config": {"type": "cloud", "networking": {"type": "limited", "allow_mcp_servers": true,
             "allowed_hosts": ["<YOUR_HOST>"]}}}'
```

5. Have a vault ready that holds the MCP server's credential. The platform pairs the vault entry with the manifest's server by comparing URLs.

6. Open a session that names the agent, the environment and the vault.

```bash
curl -sS https://api.anthropic.com/v1/sessions "${H[@]}" -d '{"agent": "<AGENT_ID>",
  "environment_id": "<ENVIRONMENT_ID>", "vault_ids": ["<VAULT_ID>"]}'
```

From there, post `user.message` events to the session and read its event stream.